Composing a speech while waiting for a flight, brainstorming gift ideas while shopping, translating menus on a trip and drafting a business proposal between meetings are four situations in which Anthropic said Claude is ready to assist. The examples span both work and fun, which is how Anthropic framed its pitch on July 16, 2024 for the newly announced Claude Android app.